**What keeps a conversation on its fallback model**

Changing the `system` prompt, the `tools`, the opening messages or the named model means a Claude API request no longer matches the conversation that fell back earlier. A request from a different workspace falls outside the scope as well. Time is the other limit: the arrangement holds for roughly 1 hour, measured from the most recent request it handled. These conditions govern sticky routing, the server-side fallback (beta) behavior that directs later turns to the fallback model.